# House style for tools exposed to Claude

This style guide covers user-defined tools passed in the `tools` parameter of the Claude Messages API, with supported models such as `claude-sonnet-5-5`. Each rule states its reason.

## Rule 1: group related actions

Don't add a tool for every action. Where `create_pr`, `review_pr` and `merge_pr` would otherwise stand side by side, write one tool and let an `action` parameter choose the operation. *Reason:* a smaller set of more capable tools leaves Claude less ambiguity when selecting and is easier for it to navigate.

## Rule 2: name by service

When tools span multiple services or resources, put the service first: `github_list_prs`, `slack_send_message`. Every name must match `^[a-zA-Z0-9_-]{1,128}$`, which means at most 128 letters, digits, underscores or hyphens, and at least one character. *Reason:* prefixes keep selection unambiguous as the library expands, particularly under tool search.

## Rule 3: answer four questions in the description

The `description` is plain text. It should say:

1. What does the tool do?
2. When should it be used, and when shouldn't it?
3. What does each parameter mean, and how does it alter the tool's behavior?
4. Which caveats or limitations matter? If the name could suggest more than the tool delivers, say which information it doesn't return.

A tool grouped under Rule 1 should therefore explain how its `action` parameter changes what happens.

## Rule 4: return little, and make it meaningful

A response should include just the fields Claude needs in order to reason about its next step. Identify things with semantic, stable identifiers such as slugs or UUIDs, and avoid opaque internal references. *Reason:* a bloated response wastes context and makes the important information harder for Claude to extract.